Eligibility marks are the entries on Claude Platform user profiles which record that an end customer qualifies for zero data retention (ZDR). A mark of the list type carries the ID of the eligibility list version it was matched against. Marks already made are unaffected when Anthropic releases a new version of the list or retires an old one, so there is no need to send them again.